`claude_code_runner_pool_secret_minted` is the Compliance API activity, returned by `GET /v1/compliance/activities`, that records the minting of a registration key for a self-hosted Claude Code runner pool. Runners present this key to join the pool. The key itself is never recorded. The activity carries `jti` and `runner_pool_id` as strings, plus two optional fields, `expires_at` and `label`.